Anthropic's announcement of August 21, 2026, titled "Bringing the cybersecurity capabilities of Claude Mythos 5 to more defenders," set out four steps. Claude Mythos 5 would be integrated into partners' cyber defense tools, which was described as coming soon. Scans in Claude Security, Anthropic's codebase vulnerability scanner, began running on Mythos 5. Anthropic launched the Defender Advantage Fund (0xDAF), with $35 million in credits for open-source security. It also shared plans to expand the Cyber Verification Program, which gives vetted defenders reduced safeguards.